**No environment key to hand the worker, no memory store to attach**

A developer setting up a `self_hosted` environment for Claude Managed Agents, where their own worker runs the agent's tools, may expect to configure an environment key and to attach a memory store to sessions. On one platform neither expectation holds. The worker proves its identity with IAM instead of that key, and memory stores are unavailable to its sessions. That platform is Claude Platform on AWS.